**Giving a folder of helpers a name**

Priyanka, a mobile developer, has gathered her Claude Code review instructions and a few automation commands into one folder. She wants the bundle to carry a proper name, a release number and a one-line explanation, and so far she has kept those in a text note that no tool reads.

In a Claude Code plugin, that information belongs in the manifest. A plugin is a directory of components such as skills and hooks, and its manifest is a JSON file at this path inside the directory:

```
.claude-plugin/plugin.json
```

The manifest supplies the plugin's name. It can also carry a version, a description and other metadata, which covers everything in Priyanka's note. Plugins usually have a manifest, though not every one does.